Letting Claude send `GET` requests to a service while refusing `DELETE` takes finer control than a list of allowed websites. Claude Tag, Claude's Slack agent, provides that control by HTTP method and path once a credential has been saved, as long as the credential has an allow rule. An Owner or Claude Tag Admin sets it from the **Access from** table on the connector's page: the credential row's **⋮** menu has **Edit**, which brings up the **Edit connection** dialog.